The manager of a landscaping company writes Claude a long message about a crew supervisor opening. He covers the title, duties, pay and location, and adds "send it to DocuSign" about the offer letter. He does not want to repeat himself or answer a slow chain of questions.

The job-post-builder skill in Anthropic's Small Business plugin addresses this in its role intake reference, which covers what Phase 1 collects before research or writing. It tells Claude to ask for whatever is genuinely missing in one grouped message rather than one question at a time. When the user has already provided most of the details, including a stated preference like "send it to DocuSign", Claude is to extract and confirm them rather than re-ask.

For the manager, that means a confirmation of what he already said and a single message covering any remaining gaps.